**I'm new to Docker. What's the full command for running Anthropic's Computer Use Demo in development, and what are all those flags for?**

For the `computer-use-demo` project in anthropics/claude-quickstarts, export your key and then start the container:

```bash
export ANTHROPIC_API_KEY=%your_api_key%
docker run \
    -e ANTHROPIC_API_KEY=$ANTHROPIC_API_KEY \
    -v $(pwd)/computer_use_demo:/home/computeruse/computer_use_demo/ `# mount local python module for development` \
    -v $HOME/.anthropic:/home/computeruse/.anthropic \
    -p 5900:5900 \
    -p 8501:8501 \
    -p 6080:6080 \
    -p 8080:8080 \
    -it computer-use-demo:local
```

The `-e` flag passes the API key into the container. The `.anthropic` mount keeps settings such as the API key and custom system prompt between runs, and the other mount exposes your local Python module. Four ports are published: 5900 for direct VNC (remote desktop) connections, 8501 for the Streamlit interface, 6080 for the desktop view, and 8080 for the combined chat and desktop interface. The image is run with `-it`.